A developer who compares the visible text of a Claude API response with its output token count may find the count much higher than expected. Thinking, Claude's reasoning ahead of the answer, accounts for the gap: all of it is counted as output, yet only a summary comes back, or no thinking text at all. To learn how much of the total went to reasoning, read `usage.output_tokens_details.thinking_tokens` in the response.